Kwame, an analyst who also writes code, already has a year of sales figures sitting in workbooks. He has no need for a fresh template. What he wants is to test whether an AI agent can work through the numbers he has, rearrange them and tell him what stands out.

The Excel Demo from Anthropic, a desktop application built with Electron and the Claude Agent SDK, covers this case as well as generation. Alongside creating new workbooks, it can analyze and manipulate existing spreadsheet data, and its data analysis feature extracts insights from spreadsheets that already exist.

Kwame can install the demo locally, supply an Anthropic API key and start it with `npm start` to experiment. It is a demonstration intended for local development only, so it should not be deployed to production or used at scale as a reporting system.